# Design note: whole-project work in Claude Code

**Question.** When does a task suit Claude Code better than an inline code assistant?

**Scope of view.** An inline code assistant that sees only the current file is limited to that file. Claude Code sees the whole project and can work across it. Given "fix the authentication bug," it searches for the relevant files, reads several of them for context, makes coordinated edits across them and runs tests to verify the fix. It commits the changes if you ask it to.

**Reasoning.** Claude Code uses Claude models to understand code and reason about tasks. Claude can read code in any language, understand how components connect and figure out what must change to reach the goal. Complex tasks get broken into steps, which Claude executes and adjusts as it learns more.

**Ability to check.** Verification depends on running things. Starting `claude` gives Claude Code access to the user's terminal, so whatever the user can run from the command line, Claude can run too: scripts, package managers, build tools, system utilities and git.

**Tool selection.** Claude chooses tools from the prompt and from what it discovers along the way. A request such as "fix the failing tests" shows the pattern. Claude might begin with the test suite, study the error output, search out the source files involved and read them. It might then edit those files and finish with a second test run to confirm the result.

**Conclusion for planning.** A change that touches several files and needs a test run to confirm it uses both of these traits: project-wide visibility and command execution.